Google Cloud's gateway, served at `claude.googleapis.com`, is the entry point for every request to Claude Models on Google Cloud (Anthropic managed). It does three things in sequence. First it checks the Google Cloud credentials. Next it checks whether the caller has the IAM permission that this particular request needs. Last, it forwards the request to Anthropic. Validation of the request is Anthropic's job and happens after the forwarding step.